The general counsel of a company with offices on several continents needs one internal AI policy and wonders which country's guidance should serve as the model. The policy-starter skill, in the ai-governance-legal plugin of Anthropic's claude-for-legal repository, does not have Claude pick a single country. For multi-jurisdiction organizations it says to use all applicable model policy sources and to note where they diverge.

The skill gives three examples of divergence: the EU requires human oversight documentation that the US doesn't, Australia focuses on voluntary ethics frameworks, and Singapore focuses on sectoral regulation. The jurisdictions that apply come from `## Regulatory footprint` in the practice profile, the file that describes the team. The skill produces a draft and surfaces the choices without recommending a position on the hard calls, so the general counsel makes them.